**Our classifier has never used thinking. The Claude model we're eyeing has it permanently on. Will that show up on the invoice?**

It can. A workload that ran with no thinking may bill more output tokens after moving to a model where thinking is always on, even with identical prompts, so measure output spend on the new model instead of carrying over old numbers. Once there, effort (`output_config.effort`) is your main control over how much is spent on thinking. Run your evaluation at different effort levels, each in its own session, and read cost and quality together. Switching thinking off isn't a dependable fallback, because some current models answer a disabled or budgeted `thinking` setting with a 400 error.